A procurement officer at a large manufacturer is asked whether there is any launch offer to offset a pilot of Anthropic's tool for reviewing, fixing, and approving code changes. He also has to know the deadlines so that engineering can schedule the pilot.

With the November 23, 2026 launch of Claude Ship, Anthropic offered eligible Claude Enterprise organizations at least $10,000 in Claude Ship credits. Terms apply, and the offer was stated for eligible Enterprise organizations only.

Two separate clocks govern it. The credits must be claimed by January 15, 2027, and once claimed they must be used within 30 days. Because the 30-day period runs from the date of claiming, the claim is best timed for when the engineers are ready to begin, and no later than January 15, 2027.